Keeping personal accounts out of work tools is possible for organizations that use Claude connectors on a Team or Enterprise plan. The admin sets a requirement that managed authorization, meaning access provisioned centrally for the organization, is the only way the connector ever connects. That requirement is one of the admin controls in Claude's Enterprise-managed auth.